**Q: I'm fairly new to Claude plugins, so apologies if this is obvious. With the Three.js 3D Viewer, does the 3D output show up right in my chat, and is it only still models?**

Yes, it appears in the chat, and no, it is not limited to still models. According to its Claude marketplace listing, the Three.js 3D Viewer plugin generates and displays 3D content directly in the conversation. The listing names three kinds of output: scenes, models and animations. It also uses two verbs, "generates and displays", so the plugin is described as producing the 3D content as well as showing it. The listing labels it a demo interactive 3D viewer, built on the Three.js JavaScript library.